**Which plans get the merged Claude chat and Cowork? Is it desktop only?**

It isn't limited to desktop. The new Claude experience, which joins Claude Cowork and chat so you no longer choose a mode, is available on web, desktop and mobile for Pro, Max and Ultra plans. Team and Enterprise plans work differently: there it is available where Chat and Cowork unified is turned on. Being on an eligible plan doesn't guarantee you see it today, because the rollout happens in stages and accounts on the same plan receive it at different times.